**`x-should-retry: true` on a Plugins API 503**

`x-should-retry: true` accompanies the `503` that Set Plugin Installation Setting can return when several writes for the same Plugin arrive at once. In this case the write was not applied and is safe to repeat. The client should wait a second or two and then send the request again. Set Plugin Installation Setting is the Plugins API endpoint that writes an organization-owned Plugin's installation setting, and it is available to Claude Enterprise organizations only.